# Checking tool calls before they run with Inference hooks

Inference hooks, a Claude Enterprise feature, hold selected traffic until the organization's AI security server returns an allow or deny verdict. Prompts are one kind of traffic; the tool calls that Claude produces are another, and **Validate tool calls** governs them.

When the switch is active, the tool calls in each response from Claude are sent to the server, and Claude waits for the verdict. The check therefore happens before the tools execute.

Three conditions must all hold for this to occur:

1. **Validate tool calls** is on. A new configuration starts that way.
2. **Check prompts and tool calls** is on, which is also its default. Tool validation is an add-on to prompt checking: with the parent switch off, **Validate tool calls** appears off and is locked.
3. **Enforce verdicts** is on. It is the main control, and with it off no switch sends anything to the server.

The file switches follow the same parent-and-child pattern with the opposite defaults. **Check files** (beta) starts off, and **Send file content** starts off too and can be enabled only while **Check files** is on.

Timing matters when an Owner flips the switch. A change to **Validate tool calls** needs roughly a minute to spread to every Anthropic server, so a test run right after enabling it may not reflect the new setting. The same delay of about a minute applies to **Enforce verdicts** and to the other switches and values that determine what gets checked. For **Enforce verdicts**, requests already in flight when it changes complete under the earlier setting.